**I triggered my deployment by hand, yet `last_run_at` didn't move. Is something broken?**

Nothing is broken. On the Anthropic Terraform provider's `anthropic_beta_deployment` resource, the read-only `schedule.cron.last_run_at` attribute tracks scheduled runs only, and manual runs do not update it. Its value is the time the most recent scheduled run actually started.

Two other behaviors are worth knowing. The attribute is null until a scheduled run completes, so a deployment that has only ever been run manually shows null. The value is also preserved after the deployment is archived, so the start time of the last scheduled run remains readable afterward.